Fatima administers Claude for a retail chain and deliberately gave twelve seasonal staff a spending cap of zero. Now the usage page lists them as blocked, yet the lost-days total has barely moved, and she wonders whether the numbers are wrong.

They are consistent. On Claude Enterprise plans, setting a user's extra-usage spend limit to $0 turns extra usage off for that person entirely. In the "Blocked by a spend limit" section of Organization settings > Usage, such users can appear in the "Blocked right now" count. Their time, however, isn't counted as time lost to a spend limit. The "Member-days lost this month" figure and the time-at-limit chart include only members whose limit is above $0 and who reached it. Fatima can click "Blocked right now" to see the names and separate her twelve intentional cases from colleagues who ran out of room.